An engineer has built an implantable sensor and asks whether his hospital's ethics review is enough to begin testing it in patients, or whether the federal regulator has to see it first.

According to the Section 10.6 guidance of Anthropic's clinical-trial-protocol skill (anthropics/life-sciences repository), the answer under 21 CFR 812 depends on risk. Implants, life-support devices and devices of substantial diagnostic or therapeutic importance are Significant Risk (SR), so his needs a full investigational device exemption (IDE). The IDE goes to FDA for a 30-day review, institutional review board (IRB) approval follows, and then the study begins. Investigational labeling, annual FDA reports and safety reports are also required.

A device that doesn't meet SR criteria is Non-Significant Risk (NSR). It follows an abbreviated IDE, which needs only IRB approval with an NSR determination, though FDA may audit.